The `description` argument of `anthropic_beta_memory_store`, the Anthropic Terraform provider's resource for a container of agent memories, is optional free text of up to 1,024 characters saying what the store contains. When the store is attached, the description is included in the agent's system prompt, so it should be worded to be useful to the agent.

```terraform
description = "Runbooks the agent reads before acting and extends with what it learns."
```